**Drawing the line in the version history**

An architecture studio updates its code-review plugin weekly, and today's update got no answer. The developer opens the history and wonders how far back to look.

After a failed Create a version request in the Plugins API on Claude Platform, list the plugin's versions and narrow them to candidates. If you recorded the plugin's `latest_version_id` before uploading, the candidates are the versions newer than that one. If you recorded nothing, as happened here, use time: look at the versions created since your first attempt.

Each candidate then needs an ownership test. A version is yours if its `created_by` is an `api_actor` with your key's `api_key_id`. Listing is a read, so the key needs a read scope as well as `write:plugins`. For next week, the studio's script saves `latest_version_id` before it uploads.